# Comparing the error classes of the Anthropic SDK for Ruby

All errors that the `anthropic` gem raises on its own behalf descend from `Anthropic::Errors::Error`, defined in `lib/anthropic/errors.rb`. A single clause can therefore rescue the whole family:

```ruby
begin
  message = anthropic.messages.create(
    max_tokens: 1024,
    messages: [{role: "user", content: "Hello, Claude"}],
    model: Anthropic::Model::CLAUDE_OPUS_5_6
  )
rescue Anthropic::Errors::Error => e
  warn(e.message)
end
```

| Class | Meaning |
|---|---|
| `APIStatusError` | The service answered with an error. |
| `APIConnectionError` | A transport failure with no status, counted as retryable; `APITimeoutError` sits beneath it. |
| `ConversionError` | A typed reader's value didn't fit the model. |
| `RetryableError` | Raised by middleware, or wrapped anywhere in the `cause` chain, to opt a failure into the retry loop. |
| `ConfigurationError` | A problem in the credentials/config layer. |

The first two share the parent `APIError`. `APIStatusError` carries `url`, `status`, `headers`, `body` and a parsed `type` taken from the body's `error.type`. Its factory, `APIStatusError.for`, selects a subclass from the status: `BadRequestError`, `AuthenticationError`, `PermissionDeniedError`, `NotFoundError`, `ConflictError`, `UnprocessableEntityError`, `RateLimitError` or `InternalServerError`, falling back to plain `APIStatusError`.

A `ConversionError` message points to `Model[:field]` as the way to reach the raw value, and the underlying error is in `cause`. Some features also define subclasses of their own, including `Credentials::WorkloadIdentityError`, `APIResponse::ConsumedBodyError` and the session accumulator's `AccumulationError`.

Certain conditions fall outside the family on purpose, so the clause above does not catch them. Bad arguments or option combinations at public entry points raise `ArgumentError`, and a resource that a platform client can't offer raises `NotImplementedError`.